**How should I word a bounding-box prompt for Claude?**

*I believed scale-free values were the safe choice, so my prompt says "give coordinates between 0 and 1000." Results are rough.*

Switch the request to absolute pixel coordinates, which is the form Claude handles best. Normalized ranges such as 0 to 1000 work poorly. Spell out the format as well, including which corners the numbers describe:

```text
Return the bounding box of each table as [x1, y1, x2, y2]
(top-left and bottom-right corners) in pixel coordinates.
```

If your downstream system wants scale-free values, compute them in application code after the response arrives. The pixels refer to the image after Claude resizes it, so divide by those resized dimensions, excluding the padding Claude adds.